# External key configs in the Claude API

The beta reference of the Claude API has six endpoints for external key configs, all under `/v1/organizations/external_keys`. An external key config is a configuration that an organization creates and owns, and that can be validated against the customer's KMS (key management service).

Two endpoints act on the collection as a whole. Sending `POST /v1/organizations/external_keys` creates an external key config owned by the caller's organization. Sending `GET` to that same path lists the external key configs in the caller's organization.

Three more endpoints address one config through its ID, at `/v1/organizations/external_keys/{external_key_id}`, and the HTTP method decides what happens. `GET` retrieves that single config from the caller's organization. `POST` updates it, and the update is partial: any field omitted from the request is left unchanged. `DELETE` deletes the config.

The sixth endpoint, Validate External Key, adds `/validate` after the ID. It validates the external key config against the customer's KMS.

```
POST   /v1/organizations/external_keys
GET    /v1/organizations/external_keys
GET    /v1/organizations/external_keys/{external_key_id}
POST   /v1/organizations/external_keys/{external_key_id}
DELETE /v1/organizations/external_keys/{external_key_id}
POST   /v1/organizations/external_keys/{external_key_id}/validate
```

Three of these six use `POST`, so the path is what tells them apart. With no ID, the request is Create External Key. With an ID, it is Update External Key. With an ID followed by `/validate`, it is Validate External Key.